**Which endpoint and Region do EFS calls use on Bedrock? The customer's project is in `us-east-1`, but our app servers usually call another Region.**

Follow the project. For Enterprise Frontier Safeguards (EFS) on Amazon Bedrock, a platform sends each request to the `bedrock-runtime` endpoint in the Region of the end customer's Bedrock project. With a project in `us-east-1`, that customer's EFS traffic goes to `bedrock-runtime` in `us-east-1`, whatever Region your other Claude calls use.

Check your routing for one more restriction: a request that names an end customer's project can't use an application inference profile. Each EFS request must also name both the project and the user profile linked to it.